A run of `/claude-api migrate` produces explanations and a checklist along with its edits. The subcommand belongs to the `claude-api` Agent Skill and updates a codebase for a newer Claude model. While editing, it says what it is changing and why. At the end it lists what the developer should verify personally, which typically means integration tests, prompts that control length, and new baselines for cost and rate limits.